"Your CA was revoked" is the second case an Owner considers when checking a Claude Enterprise MCP tunnel after a leak, and it is followed only when no certificate or token turned out to be unknown. Calls fail until the certificate authority (CA) is replaced. If the leaked credential was a connect token, new connect tokens are deployed first. The Owner then asks the engineer to follow the "If the CA was revoked" procedure.